**My agent loop appends every streamed content block to the history and runs any tool call it sees. Now that I'm using strict tools on the Claude API, is that still fine?**

Both habits need a check added. When you stream a strict tool call, its block can remain open with truncated input, and this holds even with fine-grained tool streaming (`eager_input_streaming`) turned on. Seeing a tool call in the stream therefore isn't enough reason to execute it. Look at the response's stop reason, and run the tool only when it is `tool_use`.

The history needs filtering as well. An open block must not be sent back in your next Claude API request, so leave it out of the messages you build for the following turn.